The smart reports limit in Claude Enterprise is 10 reports per organization per month, and reaching it blocks the creation of new reports. The block lifts when the limit resets, which happens on the first day of the next calendar month. That reset date is displayed on the smart reports page. An organization that needs additional reports sooner should contact its account team.